**My Claude call on Bedrock came back with a stop reason of `max_tokens`. I'd been treating anything other than a tool request as "Claude finished its answer". Is that safe?**

Not quite. On Amazon Bedrock, the stop reason `"max_tokens"` means that generation hit the output limit. Claude stopped because of that ceiling, which is a different situation from `"end_turn"`, the value returned when the model finished generating its response.

A tool use loop that breaks whenever the stop reason isn't `"tool_use"` exits on `"max_tokens"` just as it does on `"end_turn"`, so the exit alone doesn't tell you which one happened. To distinguish them, look at the actual value in Python:

```python
hit_limit = response["stopReason"] == "max_tokens"
```